One continuous shot of 4, 8 or 12 seconds, with no cuts between segments and no need to keep the same voice from one segment to another, is the brief that the QuickDesign skill matches to Sora 2 Image-to-Video (`sora2-i2v`). The voice condition exists because Sora 2 has no support for `audio_urls` as an input. This guidance comes from the QuickDesign skill's model notes in the anthropics/claude-plugins-community repository.